**Letting Claude read notes kept in OneNote**

A member who wants Claude to work from OneNote notes first turns the pages into a PDF using OneNote's export, and stores that PDF in OneDrive or SharePoint. The conversion is needed because notebooks and their pages stay unreadable to Claude even when it locates the OneNote file. This limit belongs to the Microsoft 365 connector that Claude for Government members use in Claude Desktop, which can read the saved PDF.